Working with library content in Claude is covered by four tools named Search Library, Library Transcript, Download Library Transcript and Library Event Details. A user's own calls are handled by a separate four: My Calls, Search My Calls, Get Call Transcript and Download Call Transcript. All eight come from the same plugin in the Claude marketplace, the expert network plugin GLG.